Every month Nadia, the finance-minded co-founder of a small edtech company, watches the AWS bill against a hard limit that is paid mostly from promotional credits. A developer has just opened a pull request that edits Terraform files, the code that defines their cloud infrastructure, and she is uneasy approving it with that limit in mind.

For this situation the AWS Startups Solution Architecture plugin, available in the Claude marketplace, offers the cost-regression-check skill. Its listing says the skill is meant for a company that pays its AWS bill from a fixed monthly ceiling, often funded by credits, and that asks about a pull request or another infrastructure-as-code change, with Terraform named as an example. Nadia's company has the fixed ceiling, the credits and the Terraform change, so cost-regression-check is the skill to use on that pull request.